**Help with Knock guides in React**

Setting up, rendering and debugging Knock guides in React is the focus of one skill in the Knock plugin, a notification-building plugin in the Claude marketplace on claude.com. More broadly, that skill offers guidance on implementing Knock's in-app user interface in a web app. A developer adding Knock guides to a React web app would turn to this skill, which is called knock-in-app-ui.